**Cloud coverage and who the token belongs to**

Franchisees run a hotel chain's guest-messaging assistant on different clouds. The lead developer asks whether refused requests can be retried cheaply on a second Claude model everywhere, and whether any backend service can send the retry.

Fallback credit, which bills the cache-read part of a retry at the read price, is in beta on the Claude API, Claude Platform on AWS, Microsoft Foundry, Amazon Bedrock, Amazon Bedrock (bedrock-runtime), and Claude Models on Google Cloud in both its Anthropic managed and Google managed forms. It works through the Messages API, with `fallback-credit-2026-07-01` on both requests.

The second question depends on the platform. Amazon Bedrock and Claude Models on Google Cloud (Google managed) have no workspaces, so the token is bound to the caller identity. On those deployments, send the retry under the identity that received the refusal.